**Choosing how the server logs in to HashiCorp Vault**

A self-hosted Claude Managed Agents server deployed with Docker Compose, directly on a host, or through the server Helm chart can log in to HashiCorp Vault with a role ID plus a secret ID kept in a file. That method is `approle` under `secret_store`, with the fields `role_id` and `secret_id_file`. When your Vault uses a login method other than `approle` or `kubernetes`, run Vault Agent next to the server and have it write its token to a file. Give that file's path, such as `/run/vault/token`, in `token_file`.